**Got `schema_enforcement_failed` back from the Claude API. The output looks nearly right, so can I patch it up and run the tool calls anyway?**

Don't. `schema_enforcement_failed` is a value of the response's `stop_reason` field, and it means the output never matched the schema you supplied. The correct handling has two parts: throw the output away, and execute no tools from it, however close it appears.

In the Python SDK, put the check ahead of any code that parses the content or dispatches tools:

```python
if response.stop_reason == "schema_enforcement_failed":
    print("Output did not match the schema; discarding it")
```

Compare this with `tool_use`, the stop reason that does tell your application to execute a tool and continue.